Converse does not support Resumable Messages on Amazon Bedrock (bedrock-runtime). Resumable Messages are the Messages API beta in which a long response pauses with a resumption token and a later request continues the same turn. On bedrock-runtime, that beta runs through InvokeModel only. A second limit concerns location: the feature isn't available in AWS GovCloud, even for requests that use InvokeModel with a supported model such as Claude Sonnet 5.5.